`ccr_session_deleted` carries a `created_at` equal to the moment a session in the cloud was deleted, yet the activity can reach the Claude Compliance API Activity Feed much later. After the Compliance API or the organization's retention policy deletes the session's chat, arrival can take hours or days. The late record lands in a time window that a collector may already have read. Collecting it means querying older windows again and deduplicating the results on `id`.